**Self-test: dropped thinking blocks in batches and token counts on Claude Platform**

These exercises concern models with preserved thinking, for example `claude-opus-5-5` or `claude-fable-5-2`. A thinking block is invalid when it fails the prefix check, meaning that content before it changed after Claude produced it. The `prefix_mismatch_behavior` setting, inside a `block_binding` object, governs how that is handled; on Messages and token counting requests it goes with the beta header `anthropic-beta: thinking-binding-controls-2026-08-01`.

**Exercise 1.** A colleague writes `block_binding` directly under a Message Batches item's `params`. Correct the placement.

*Answer.* It goes one level deeper, within the item's `params.thinking`. Written out, the path is `params.thinking.block_binding.prefix_mismatch_behavior`.

**Exercise 2.** A batch item holds a conversation whose earlier user message was edited, and it sets no `prefix_mismatch_behavior`. Name the possible fates of the invalid thinking blocks.

*Answer.* There are two. The API drops them, or, on some models, it can let them through. In neither case does the item get the 400 error "The block is bound to a different conversation".

**Exercise 3.** A history with three thinking blocks is sent to token counting on the Claude API with the beta header and `"drop_block"`. Two blocks fail the check and are dropped. Do their tokens appear in the result?

*Answer.* No. The returned count excludes dropped blocks, so those two contribute nothing to it.

**Exercise 4.** In exercise 3, which response field identifies the two blocks?

*Answer.* None does. Claude API token counting has no `input_transformations` array, the list of dropped blocks and reasons that a Messages response carries under the beta header.